AWS SigV4 signing authenticates the sample Update a Credential request on Claude Platform on AWS, where no Bearer API key is sent. Update a Credential is the beta endpoint (`anthropic-beta: managed-agents-2026-04-01`) that modifies a credential in a vault. With curl, three options handle authentication: one names the region and the service `aws-external-anthropic`, one supplies the access key pair, and one passes the session token as a header.

```bash
--aws-sigv4 "aws:amz:$AWS_REGION:aws-external-anthropic" \
--user "$AWS_ACCESS_KEY_ID:$AWS_SECRET_ACCESS_KEY" \
-H "x-amz-security-token: $AWS_SESSION_TOKEN"
```